A vendor or supplier providing goods or services puts a company on the purchasing side of a contract, while a customer buying the company's product or service puts it on the sales side. That question gets answered ahead of any comparison with the escalation matrix, and Claude is told to ask if the answer isn't obvious. The rule comes from escalation-flagger, one of the skills in the commercial-legal plugin of Anthropic's claude-for-legal GitHub repository.